**NightVision and its Claude plugin**

NightVision, as its listing in the Claude plugin marketplace describes it, is a white-box-assisted DAST and API Discovery platform. DAST stands for Dynamic Application Security Testing. The platform's stated purpose is to find exploitable vulnerabilities in two kinds of software: web applications and REST APIs.

The NightVision plugin carries the platform's security scanning into the development workflow. A developer uses natural language to ask for four kinds of work: configuring scans, triaging findings, discovering APIs and setting up CI/CD integrations. Each kind of work corresponds to one of the plugin's four core skills, which are named Scan Configuration, Scan Triage, API Discovery and CI/CD Integration. A skill can also be invoked directly by its slash command:

```
/scan-configuration
/scan-triage
/api-discovery
/ci-cd-integration
```

API Discovery, the capability that appears in the platform's own description, works from source code. The skill of that name uses static analysis to extract OpenAPI specifications, which are descriptions of an API, and it needs no running application to do so. It covers frameworks in six languages: Python, Java, JavaScript, C#, Go and Ruby. The same skill can diff specs, comparing one with another to detect breaking API changes.